A script that is missing, larger than 4 MiB or on a network path counts as holding nothing for Claude Code's privacy mod, so the call continues; a script the engine could not hold while its rules checked it, `UNHELD` or `RULES_MOVED`, brings a refusal in words of its own. Links are avoided because the check for the user's email address happens ahead of any approval: only a plain file with no link in its path is read, though a process already writing the folder could swap one in uncovered. That path walk starts at the working directory and uses `$.fs.list`.